Skyline is open source protein analysis software maintained by its principal developer, Brendan MacLean, at the University of Washington's MacCoss Lab. It has been in active development since 2008. Researchers use Skyline to detect and quantify proteins in things like blood plasma and tissue. That kind of measurement is vital for biomarker discovery, disease research and drug development.